**Q: My team just finished a brainstorm and I have a pile of problems, ideas and follow-ups. Does Zoom's Whiteboard MCP have anything that turns that kind of material into a board?**

It does. The Zoom Whiteboard MCP tool `create_a_whiteboard_for_brainstorming` creates a whiteboard from brainstorm inputs such as problems, ideas and next steps, which matches the material you have.

One warning comes with it. The Whiteboard MCP guide in the Zoom plugin, a partner-built plugin in Anthropic's knowledge-work-plugins repository, lists the tool as available on the Whiteboard MCP surface but says to validate its request schema before use. Check what shape of request the tool expects before you send your brainstorm notes to it.